**Q: Someone raised another task in the thread after Claude Tag had already filed the tickets from our call. Can it add one more, or do I open the tracker myself?**

Claude Tag can add it. Once a person in the thread has brought up the new task and named an owner for it, ask Claude to file it as a ticket. Claude posts the link to the ticket back in the thread.

As with the original tickets, this depends on Claude's tracker connection in that channel being able to create tickets. If the tracker has more than one board, say which board the ticket should go on.